**`slch_` compared with `C` and `G`**

`slch_` begins the channel ID that the Claude Tag API issues, while `C` or `G` begins the channel ID that Slack assigns. One Slack channel has both. The API is in beta and limited to Claude Enterprise organizations.

| Starts with | Issued by | Found in |
| --- | --- | --- |
| `slch_` | Claude Tag API | `id` on a channel, `slack_channel_id` in bodies and responses |
| `C` or `G` | Slack | `slack.channel_id`, the `slack_channel_id` query parameter |

`slack_channel_id` appears in both rows, so its position determines which form belongs there.